**Timeline: Claude's Compliance API reaches Cowork and Claude Code (August 2026)**

The Compliance API is the interface through which an organization's compliance and security teams pull data about how Claude is used. In August 2026, Anthropic widened its coverage in two dated steps.

**August 11, 2026: the beta.** Anthropic announced that the Compliance API had extended its coverage to two more products. Claude Cowork was covered in the desktop app, on the web and on mobile. Claude Code was covered in the CLI (command-line interface) and in the desktop app. At this stage the coverage was in beta, and it was offered to Claude Enterprise customers.

The beta left out several ways of running these products:

- Claude Code on the web
- Claude Code accessed through the Claude Platform
- Sessions run on Amazon Bedrock, Google Cloud's Vertex AI, or Microsoft Foundry

**August 26, 2026: the update.** Fifteen days later, Anthropic reported two changes in status. First, coverage for Cowork (desktop, web and mobile) and Claude Code (CLI and desktop) had become generally available. The surfaces named in this update matched the ones announced for the beta on August 11. Second, Anthropic said that coverage for two further areas was in beta: Claude Science, and the Microsoft 365 add-ins for Excel, Word, PowerPoint and Outlook.

As of August 26, 2026, then, Cowork and Claude Code had moved from beta to general availability on the listed surfaces, while the four Microsoft 365 add-ins and Claude Science were at the beta stage.